# How to attach a customer-managed encryption key to a Claude API Workspace

A customer-managed encryption key (CMEK) is a key in your cloud key management service (KMS). When a Workspace references one, data stored for that Workspace is encrypted with it. The reference is the `external_key_id` body parameter of the beta Create Workspace endpoint, `POST /v1/organizations/workspaces`.

1. **Confirm that CMEK is enabled for your organization.** Setting `external_key_id` requires it.
2. **Create a key configuration with the External Keys API.** Its ID is the value that you pass.
3. **Check the ID carefully.** The field is write-once. After a key is attached to a Workspace, it cannot be detached or replaced.
4. **Send the request.**

```json
{
  "name": "Research",
  "external_key_id": "<key configuration ID>"
}
```

## On Claude Platform on AWS

Several rules are specific to this platform:

- For an AWS KMS key, the value of `external_key_id` is the key's ARN.
- Your organization's own key must be a single-Region key, located in the same Region as the Workspace.
- If that key lives outside the Workspace's AWS account, the only way to attach it is to update an active Workspace. It cannot be attached in the create request.
- The key is validated against the Workspace at the moment it is attached. A problem in the key policy therefore comes back as an error on the request that attaches the key.

## Rotating the key later

Rotation happens in your cloud KMS, where you rotate the underlying key. The Workspace's `external_key_id` stays the same, so new key material needs no new value in that field.